A wedding planner's client portal sends reminders on the wrong day, and one page looks cramped. She wishes she could have the AI track down the faulty logic, and that she could show it a picture of the page rather than describe it.

Bubble, the no-code app development platform, named both abilities as work in progress in its Claude customer case study. At the time of the case study, Bubble was integrating its app debugging tools with Claude so that users could fix logic bugs directly. It was also adding multi-modal features, meaning input beyond text, such as sharing app screenshots to iterate on generated user interfaces. The case study presents these under what lay ahead and gives no release dates, so the planner should check what Bubble currently offers before depending on either.